# Case study: the third host nobody checked

This hypothetical scenario follows a team that runs a Claude Enterprise MCP tunnel on three Docker Compose hosts and supplies its own server certificate. The team was moving to a new certificate authority (CA).

**What happened.** An Owner added the new CA to the tunnel. An operator renewed the certificate on two hosts, ran a tool call, and asked for the old CA to be revoked. Requests on the third host failed immediately, because that host still served a certificate signed by the old CA.

**Why it failed at once.** A revoked CA gets no grace period. An install that still uses it fails requests until one of two things happens: an Owner adds the CA to the tunnel again, or the CA on that install is replaced.

**What should have been done differently.**

- *Renewal covers all installs.* The server certificate has to be renewed from the new CA everywhere, and the new CA's `ca.crt` is the file to check it with.
- *Each host proves it stopped serving the old certificate.* From the deployment directory, run:

  ```bash
  docker compose logs --since 1h mcp-proxy
  ```

  A host qualifies if the output contains `TLS certificate reloaded` with a time later than the file copy. It also qualifies if its containers were created again after that copy. A reload line from before the copy doesn't count.
- *The test comes at the right moment.* The tool-call test belongs after every install serves the new certificate and before the revocation request. Here it ran with one host unfinished, so it was too early to clear the old CA for revocation.